**I'm new to publishing plugins for our Claude Enterprise organization. My plugin's name is unique, so why does the Plugins API give me a 409 saying `skill_name_taken`?**

The collision is on a skill inside the plugin, not on the plugin's own name. This code appears when the plugin is in the library marketplace and one of the skills it contains is named the same as an existing organization skill. Read `error.details.skill_name` in the response body to learn which skill clashes.

You have two ways forward. Retry with an upload, or a version, that contains no skill by that name. Alternatively, remove the organization skill in claude.ai so that the name no longer conflicts.